**`anthropic_beta_claude_tag_slack_channel` versus `anthropic_beta_claude_tag_slack_workspace`**

These two Terraform resources for Claude Tag (Claude in Slack) differ in reach. `anthropic_beta_claude_tag_slack_channel` can set a channel up in Claude Tag and then manage its settings. `anthropic_beta_claude_tag_slack_workspace` works on a workspace that is already set up, for example one connected by an organization owner, and manages its settings. They share a hazard: on a target that is already set up, the first apply clears stored settings absent from `settings`, with no way back. Both rely on the beta Claude Tag API, for Claude Enterprise organizations only.